**Trajectory contents and where reports show them**

A trajectory is saved for each (case, rep) pair of a Claude API eval, a rep being one trial of a case. It contains:

- every message
- every tool call and its result
- every error
- the grader's own inputs and outputs

In the eval report's full viewer, the Transcripts tab renders the trajectories. In the lite report, the per-case rows link to them.